`scripts/run_demo.py` launches one of the four verticals (runnable example businesses) in anthropics/commerce-agents. By default it starts the storefront; `--merchant` starts the portal instead, and `--all` starts both.

```bash
python scripts/run_demo.py retail
python scripts/run_demo.py retail --merchant
python scripts/run_demo.py retail --all
```

Each vertical has its own pair of ports: `retail` uses :3000 for the storefront and :3100 for the portal, `travel` uses :3001 and :3101, `telecom` uses :3002 and :3102, and `entertainment` uses :3003 and :3103.